**Finding the Workspace left by an incomplete create**

A create request to the Claude platform's Workspaces API can produce a Workspace even though part of the request did not, or may not, take effect. In that case the caller should not repeat the create. The ID of the new Workspace is available as the `workspace_id` string in the error's details, next to the code `workspace_created_incomplete`. The object carrying both fields is `WorkspaceCreatedIncompleteErrorDetails`.

```
workspace_id: string
```